Missing capital call data is not the same as having no capital calls, so a prep doc should neither write "none" on a platform's behalf nor derive a schedule from an unfunded commitment. When an alternative investment platform's read returns capital calls as not available, Claude is instructed to report just that, quoting the platform where the read captured its wording. The rule governs the held-away alts line, the one-line summary of alternative investments produced by `/pre-meeting` in Anthropic's Claude for Financial Advisors plugin.